Two documents on a junior accountant's desk disagree about one investor's share of the quarter's profit. One is the statement produced for that investor, and the other is the fund's valuation package. She isn't sure which to treat as correct.

For this kind of check, the nav-tieout skill in the statement-auditor plugin of Anthropic's anthropics/financial-services repository assigns the roles explicitly: "**The generated statement is the thing under test.** The NAV pack is the source of truth." The NAV pack holds the fund's net asset value components, and the statement is the one generated for an LP, or limited partner. The check runs in one direction: Claude draws its inputs from the NAV pack, recomputes the LP's capital account, and compares the statement with that result. Under this skill, her disagreement is recorded as a mismatch on the statement's line.